**What do the text chunks look like in a Managed Agents preview, and how do I tell where each belongs?**

In Claude Managed Agents (beta), once you preview `agent.message` through the `event_deltas[]` stream parameter, an `event_start` announces the message and `event_delta` events follow with incremental text:

```json
{
  "type": "event_delta",
  "event_id": "sevt_01abc...",
  "delta": {
    "type": "content_delta",
    "index": 0,
    "content": {
      "type": "text",
      "text": "Here is the summary"
    }
  }
}
```

Two fields place the chunk. `event_id` names the event being extended, and `delta.index` names the content block within that event. The fragment itself is in `delta.content.text`.